**Apify has thousands of scrapers. Am I right that its Claude plugin comes with tools for looking them up?**

Yes. The Apify plugin for Claude lists four tools for finding Actors, Apify's term for its scraping, crawling, data extraction and automation tools, and for getting their details. Two are for searching: `search-actors` and `search-actors-widget`. The other two retrieve information about an Actor: `fetch-actor-details` and `fetch-actor-details-widget`. The names come in pairs, with a plain version and a version ending in `-widget` for both the search and the details lookup.